A bug-triage bot should file and read issues in Linear, and its developer was about to write a wrapper function for each operation. Claude Managed Agents can connect to Linear's MCP (Model Context Protocol) server instead, with two linked entries in the agent definition:

```json
{
  "mcp_servers": [
    { "type": "url", "name": "linear", "url": "https://mcp.linear.app/mcp" }
  ],
  "tools": [
    { "type": "mcp_toolset", "mcp_server_name": "linear" }
  ]
}
```

Each `mcp_servers` entry has three required fields: `type`, which is `"url"`; `name`, which must be unique; and `url`, the server's endpoint, using Streamable HTTP transport. The `mcp_toolset` entry in `tools` grants the agent access to that server's tools, and its `mcp_server_name` refers to the server's `name`, so both read `linear` here. No credentials appear in this definition, because they belong in a vault attached to the session.